**Instructions that every session and teammate gets without code changes**

A team that wants the same project guidance applied in every session, distributed through git, and picked up with no edits to the agent's code can keep that guidance in a file instead of in SDK options. In the Claude Agent SDK that file is CLAUDE.md. Automatic discovery holds as long as the setting source for the file's level is enabled. Passing `settingSources: []`, an empty array, leaves the file unloaded, so the agent runs without those project instructions.